**`ListMediaVersions` and `HardDeleteMediaVersions`**

`ListMediaVersions` and `HardDeleteMediaVersions` are the only two statements in `anthropic-media-erasure`, the media-erasure role's policy in the Amazon S3 Terraform file for Enterprise Frontier Safeguards (EFS) on Claude Platform. The first allows `s3:ListBucketVersions` when `s3:prefix` matches `media/*` or `safeguards-data/media/*`. The second allows a hard delete under those prefixes:

```hcl
{
  Sid      = "HardDeleteMediaVersions"
  Effect   = "Allow"
  Action   = "s3:DeleteObjectVersion"
  Resource = ["${local.bucket_arn}/media/*", "${local.bucket_arn}/safeguards-data/media/*"]
},
```

Neither statement grants a KMS action. Anthropic's published Terraform copy exists for review; the customer runs only the file supplied by the **Connect storage** dialog box.